Lower latency, data-sovereignty requirements and existing cloud agreements are reasons to choose regional endpoints when Claude runs in a GitLab pipeline. For IAM-based access with cross-region options, the provider is Amazon Bedrock. For a GCP-native setup with Workload Identity Federation, it is Google Cloud's Agent Platform. For SaaS access, it is the Claude API. This choice among three providers, meant to address data residency and procurement needs, is the provider abstraction of the beta integration Claude Code for GitLab CI/CD.